**Q: No framework, just plain JavaScript. How do I start a Zoom video session with the prebuilt UI?**

A: The vanilla JS quick start in the Zoom plugin's `ui-toolkit/web` skill imports the Zoom Video SDK UI Toolkit and its stylesheet, gets a DOM element to act as the container, and calls `joinSession` on it:

```javascript
import uitoolkit from "@zoom/videosdk-zoom-ui-toolkit";
import "@zoom/videosdk-ui-toolkit/dist/videosdk-zoom-ui-toolkit.css";

const container = document.getElementById("sessionContainer");

const config = {
  videoSDKJWT: "your_jwt_token",
  sessionName: "my-session",
  userName: "John Doe",
  sessionPasscode: "",
  features: ["video", "audio", "share", "chat", "users", "settings"],
};

uitoolkit.joinSession(container, config);
```

In the skill's example the two import paths name different packages: the module comes from `@zoom/videosdk-zoom-ui-toolkit`, while the stylesheet path begins with `@zoom/videosdk-ui-toolkit`.